**Timeline of a policy-starter session**

The policy-starter skill belongs to the ai-governance-legal plugin in Anthropic's claude-for-legal repository and drafts an AI usage policy for attorney review. Its instructions to Claude set the following order.

**First: the practice profile.** Claude is to read the file that holds the team's AI role, approved use cases and existing commitments.

**Second: the scope interview.** Skipping straight to drafting is not allowed. The interview establishes which sections the policy needs, who the audience is and what the deployment context is. The user picks the sections. The skill states its reasoning in one line: "A policy that tries to cover everything covers nothing."

**Third: the web search.** Claude is told to look for current published model policies and guidance that fit the deployment context. The named places to look are the ABA, state bars, ILTA, CLOC, NIST, peer-firm or peer-company policies, current state AI laws, the EU AI Act, and sector regulators as applicable.

**Fourth: drafting.** The sections that the user selected are written, sourced from the model policies found in the search.

**Fifth: the draft package.** The output opens with the header "DRAFT FOR INTERNAL LEGAL REVIEW — NOT FOR DISTRIBUTION" and includes a sources block, a reviewer note and an adoption checklist. Because HR, IT or all staff may read it as well as legal, the skill says the header is adapted to the audience.

**Last: next steps.** The session closes with a next-steps decision tree.